**I got `status: "async_launched"` back from an `Agent` call in the Python Agent SDK. There's no answer in it. What do the fields tell me?**

That status means Claude Code's `Agent` tool is running the task in the background, so the output describes the launch rather than a finished result. `agentId` identifies the launched agent, `description` and `prompt` describe its task, and `isAsync` is `True` on background launches. `outputFile` is the path to the task output file, while `canReadOutputFile` says whether that file can be read directly.

For models, `resolvedModel` is the one in use when the agent moved to the background. `modelsUsed` lists those used before backgrounding, in order, with consecutive repeats collapsed, and is set only after a mid-run swap. Both behaviors need Claude Code v2.1.212 or later.